`IZoomVideoSDKAudioHelper` provides audio controls in the Zoom Video SDK for Linux, and `IZoomVideoSDKVideoHelper` provides video and camera controls. The Helpers table in the Zoom plugin's Linux API reference for Claude goes on to assign other features to their own classes. `IZoomVideoSDKShareHelper` covers screen sharing, `IZoomVideoSDKChatHelper` chat messaging and `IZoomVideoSDKRecordingHelper` cloud recording. `IZoomVideoSDKLiveStreamHelper` handles RTMP live streaming, `IZoomVideoSDKLiveTranscriptionHelper` live transcription, and `IZoomVideoSDKPhoneHelper` phone dial-out.